**Simulating `/clear` in a Claude Code mod test**

After `/clear`, a mod's `$.state` values are back at their defaults. A fresh test starts in that same condition, so no reset step is required to reproduce it. What remains is to leave `session.start` unfired, send the event that comes after `/clear`, and inspect the mod's drawing. That event is `classic.SessionStart` with its `source` set to `'clear'`, fired from a TypeScript test like this:

```typescript
import { test } from 'claude-code/testing'

test('draws correctly after /clear', async ($, on) => {
  on('classic.SessionStart', () => ({}))
  await $.classic.SessionStart({ source: 'clear' })
  /* mount with $.ui.mount and check the drawing */
})
```